**How to read every member of a Workspace, page by page**

List Workspace Members, a beta organization endpoint of the Claude API, returns its results in pages. Collecting the full membership takes a forward walk with a cursor, which is the ID of an object that marks a position in the list.

1. Choose a page size. The optional `limit` query parameter sets how many items come back per page. It accepts values from `1` to `1000`, and without it a page size of `20` applies.
2. Request the first page with no cursor.

```bash
curl "https://api.anthropic.com/v1/organizations/workspaces/$WORKSPACE_ID/members?limit=100" \
    -H 'anthropic-version: 2026-10-21' \
    -H "Authorization: Bearer $ANTHROPIC_API_KEY"
```

3. Read `has_more` in the response. This boolean tells you whether further results exist in the direction you are paging. When it is `false`, the walk is finished.
4. If it is `true`, take `last_id` from the response. It is the last ID in the `data` list, typed as a string or null, and it serves as the cursor for the next page.
5. Send that value as the `after_id` query parameter. This optional string makes the endpoint return the page of results that comes immediately after the object it names.

```bash
curl "https://api.anthropic.com/v1/organizations/workspaces/$WORKSPACE_ID/members?limit=100&after_id=$LAST_ID" \
    -H 'anthropic-version: 2026-10-21' \
    -H "Authorization: Bearer $ANTHROPIC_API_KEY"
```

6. Repeat steps 3 to 5, replacing `$LAST_ID` each time with the `last_id` of the newest response and appending each `data` array to your collected list.